Amara manages operations at a logistics firm and would like Claude to have separate saved playbooks for decks, spreadsheets and PDF reports. She has held back at one, fearing that a big collection would crowd out room for the actual work in a conversation.

With Claude Skills, she can have many available without overwhelming Claude's context. The reason is progressive disclosure: Claude scans each Skill's short description first, loads full instructions only on a match, and opens reference files only when needed. In a design skill with a catalog of 400+ techniques, for example, the catalog doesn't load until Claude needs to select techniques for a specific weakness. Amara can therefore add each playbook as its own Skill, provided code execution and file creation is on in Settings > Capabilities > Skills.